Assistant prefill and the sampling parameters both cause trouble on Claude Opus 5.6. A Messages API request that ends with a prefilled assistant turn returns a 400 error, a breaking change from Claude Opus 4.5 and Opus 4.1. Structured outputs or system prompt instructions take its place. Sending `temperature`, `top_p` or `top_k` can also return a 400 error, even at the default value, which breaks code from Claude Opus 4.6, 4.5 and 4.1. Omit all three and guide the model with prompting.